An engineer at a logistics startup has two jobs this sprint. One is cleaning up a tangled module without changing what it does. The other is building a new delivery-tracking capability from start to finish.

Two official Claude Code plugins match these jobs. Plugins are installable collections of skills, commands, agents and hooks, and both of these appear under Development & Code Quality in the plugins reference of the claude-automation-recommender skill, from the claude-code-setup plugin in anthropics/claude-plugins-official.

For the cleanup, code-simplifier is meant for code refactoring: it simplifies code while preserving its functionality. For the new capability, feature-dev is meant for feature development and provides an end-to-end feature workflow with agents. He installs each by name:

```bash
/plugin install code-simplifier
/plugin install feature-dev
```